`managed-agents-2026-04-01` is the beta header for Claude Managed Agents, which is in beta. One Managed Agents feature, async tools, is chosen at the moment a session is created. In the API request the setting is the `async_tools` field. Some SDKs spell it differently: Java and PHP code uses `asyncTools`, while C# and Go code uses `AsyncTools`. All of these names refer to the same session-creation setting.